Mateo, a solo game developer, had claimed monthly API credits on his Claude Ultra plan. After two collaborators joined his studio he upgraded to a Claude Team plan, and three days later he wondered why he couldn't yet pick up credits for the team.

The upgrade changes how the credits are claimed. When someone who claimed monthly API credits on a Max or Ultra plan upgrades to Team, the Max/Ultra link ends. The team's credits must then be claimed, and two conditions apply. The person claiming them has to be a Team Owner or Primary Owner, and the Team plan has to have been active for seven days. At day three Mateo is early. Once the seven days have passed, he can claim the team's credits if he holds one of those roles, or ask whoever does.